Sofia leads a team whose engineer is proposing a change to the Model Context Protocol (MCP). She would like a respected colleague from a partner company to shepherd it through review, and asks whether any experienced person can take that role.

The role is called Sponsor, and SEP-1850, accepted on 2025-11-28, defines who holds it: a Core Maintainer or Maintainer who champions the SEP (an MCP proposal) through the review process. The colleague qualifies only if they are one of those. The sponsor reviews the proposal and gives constructive feedback, requests changes based on community input, and ensures that quality standards are met before the proposal advances. Sofia's engineer should expect revision requests from the sponsor along the way, and should look for one among the people on the MCP Maintainers list.